**Were blocked attempts quietly dropped from Anthropic's Claude Opus 5.5 elapsed-time scores?**

They were counted, with a score of 0. The runs that tested the "Time matters here" sentence and elapsed-seconds clock kept the production safety classifiers on. On DRACO, the deep-research benchmark, a classifier stopped three attempts in each configuration, and all of them fell on a single task. On Humanity's Last Exam (HLE), it stopped 3% to 4% of each configuration's attempts.

The conclusions don't hinge on those zeros. Leaving out that one DRACO task, or the stopped HLE attempts, changes no finding.